Jonas wants to trial Claude's Asana access with the mobile app team only. His plan is to save the connection first, test it quietly, and trim where it applies afterwards.

That order doesn't give him a quiet trial. In Claude Tag, the first credential added for a service from the **Claude's connectors** tab is on in every workspace and channel as soon as it is saved. If Jonas's token is the organization's first Asana credential added there, clicking **Connect** lets Claude file tasks and pull project status everywhere at once, not just in the mobile team's channel.

An admin who wants narrower reach has to address where the new connector applies before saving it. Jonas pauses on the form under **Organization settings > Claude Tag > Claude's connectors**, settles the reach question first, and clicks **Connect** only after that.